**Keeping unused code out of a marketplace clone**

Where you place each plugin in your Claude Code marketplace repository determines how much nested code your users fetch. Adding a marketplace makes Claude Code clone its repository, and of the repositories nested inside, it gets just the ones that contain plugin files. This selective handling applies to git submodules and requires Claude Code v2.1.295 or later.